**Two settings of `allowed_callers` that preserve async calls**

`allowed_callers` is a field in a tool's definition on the Claude Messages API. In a request with programmatic tool calling, either of two choices stops Claude's code from calling a slow custom tool: omit the field, or give it this value:

```json
"allowed_callers": ["direct"]
```

Claude then makes the call itself. A direct call can be async, meaning your application may reply with a `tool_result` of `status: "running"` and send the outcome later, provided the request also declares the wait tool.